**Q: I remember roughly how Claude API fast mode works. Good enough to propose it in a design doc?**

Memory isn't a safe basis; read the current Fast Mode documentation first. Fast mode, set through the `speed` field on a request, runs the same model with faster output at a higher price, and whether it fits your application depends on specifics found there:

- what it speeds up, so you know it addresses the wait you care about
- how it is rate-limited, and whether fast and standard speed share cached prompt prefixes
- what the price multiplier applies to
- what it can't be combined with, checked against the features you already use

Put those answers in the design doc, then measure on your own workload.